**Why a cloud account link deserves planning: the step you cannot reverse**

In Anthropic's Verification Portal (https://portal.anthropic.com), a company connects an AWS account, a Google Cloud project or an Azure subscription to one of its Anthropic organizations. The result is called a linked cloud account. The customer has no way to unlink it or to transfer it to a different organization; both changes go through the Anthropic account team or Anthropic support. Several planning rules follow from that.

The first concerns the organization. Look at the bottom of the portal's sidebar, where the current organization's name appears, and click the name if another organization should be selected. The right choice depends on the purpose. A link made for a program belongs to the organization that has the program or is applying for it. A link made to send user profile IDs belongs to the organization that creates your user profiles. When both purposes apply and they point to two organizations, the account team decides.

The second rule limits that sidebar switch. A company that offers Enterprise Frontier Safeguards (EFS) to its customers may have an internal organization and another that serves customers. Until those two are linked to each other, the company should leave the internal organization out of the portal entirely: no opening the portal from it, and no switching to it. Either action can block the link.

The third rule is about the cloud side. A company that uses Claude for its own staff and also for customers keeps the two uses in separate cloud accounts, and it arranges this before linking begins.